Expecting an approval request every time the server is undecided is a mistake in Claude Managed Agents. Under the `auto` policy, where the server evaluates each tool call, an undetermined call may be refused without being held for your approval. Running out of credits and hitting a spend limit are examples of organization conditions that lead there. You recognize the case by the verdict nested in the event's `evaluation` object, `{"type": "deny", "reason_code": "indeterminate"}`, which differs from the paused form only in having `deny` where that form has `ask`.